**Which model IDs have preserved thinking with prefix checks?**

Nine Claude models have preserved thinking and support the prefix check, which confirms that `system`, `tools`, and earlier messages haven't changed since a returned thinking block was produced:

- `claude-fable-5-2`
- `claude-fable-5-1`
- `claude-mythos-5-2`
- `claude-mythos-5-1`
- `claude-opus-5-6`
- `claude-opus-5-5`
- `claude-sonnet-5-6`
- `claude-sonnet-5-5`
- `claude-haiku-5-5`

Fable, Mythos, Opus, and Sonnet each appear in two versions, and Haiku appears once, as Claude Haiku 5.5. If your Claude Platform application calls none of these nine, the prefix check requires no change from you. If it calls any of them, expect the check on each request that includes thinking blocks from earlier turns.